**The `authorization_servers` field for cross-host Claude connectors**

`authorization_servers` is a field in the protected resource metadata, the JSON served at `/.well-known/oauth-protected-resource`. When a Claude connector's OAuth authorization server is on a different host than its Model Context Protocol (MCP) server, this field must point at that authorization server. Two more conditions apply to the authorization server's host. It must be reachable from Anthropic's egress IP range, and it must answer `/.well-known/openid-configuration` or `/.well-known/oauth-authorization-server`. The connector diagnostic checklist calls this step the cross-host hint.